**`PORT` and `LANGUAGE` in the Zoom plugin's scribe skill**

`PORT` and `LANGUAGE` are the two "Common App Variables" in the environment-variable reference of the scribe skill, which belongs to the partner-built Zoom plugin in Anthropic's knowledge-work-plugins GitHub repository. Neither is required. `PORT` sets the local server port. `LANGUAGE` sets the default language code, and the example given is `en-US`.

```bash
export LANGUAGE="en-US"
```